Overriding `execute`, the method that runs around every call, marks every member of the Anthropic TypeScript SDK's beta browser toolset (`browser_toolset_20260801`) as served. The model is then offered each member that is on by default, whether or not your driver handles it. Turn off the ones you don't serve through the `configs` option. In this example the driver `MyBrowser` has no support for `zoom`:

```ts
const browser = new MyBrowser(backend, { configs: { zoom: { enabled: false } } });
```